A product manager at a firm that sets up Zoom for its customers wants a portal where an account can be signed up for a core subscription, have it changed, or have it ended. Her engineer needs the exact permissions for those three actions.

They belong to the base-plan endpoints of Zoom Billing. According to the Zoom plugin's granular scopes reference in Anthropic's knowledge-work-plugins repository, each is listed with a `:master` OAuth scope only:

```
billing:write:subscribe_plan:master   Subscribe an account to a plan
billing:update:plan:master            Update a base plan
billing:update:cancel_plan:master     Cancel a base plan
```

No `:admin` or unsuffixed version is listed for any of them. The engineer also notes that cancelling is written as an `update` scope, `billing:update:cancel_plan:master`, and not as a `delete` scope.